**Working with Dropbox files from Claude without switching tools**

Someone who keeps files in Dropbox may want to search them, organize them, save generated content, or create a sharing link while working with Claude. Doing these tasks without switching tools is the stated purpose of the Dropbox connector for Claude. Listed in the Claude marketplace under the name Dropbox, it works by linking the user's Dropbox files directly to Claude.